**Cosine similarity for comparing embeddings (Claude Cookbooks)**

Cosine similarity is the measure that the Claude Cookbooks embeddings guide, `third_party/VoyageAI/how_to_create_embeddings.md` in the anthropics/claude-cookbooks repository, calls a popular choice for calculating the distance between two embedding vectors. An embedding is a text string represented as a vector of floating point numbers, and a smaller distance between two embeddings predicts that the texts are more closely related. The guide does not treat cosine similarity as the only option: it says that most distance functions will do fine.